**Q: I've done drug class safety reviews for years. When the DrugBank plugin for Claude benchmarks safety across a class, which dimensions does it actually compare?**

Five are named in DrugBank's Claude marketplace listing. Across a drug class, the plugin compares mechanisms, approval status, safety profiles, drug-drug interactions and categorized trial stop reasons, meaning the reasons that trials were stopped, sorted into categories. The information comes from DrugBank's Biopharma OS, which DrugBank describes as a connected knowledge graph of scientific and commercial data. You need an active Biopharma OS account to run these comparisons in Claude.